A ticketing platform keeps a spreadsheet of the logins that Claude uses from Slack, keyed by identifier. Some password swaps leave a row valid and others orphan it, seemingly at random.

The pattern depends on what replaced the Claude Tag credential's secret, and the Activity Feed shows it:

| Replaced by | Event | Credential `id` |
| --- | --- | --- |
| A Claude Tag API request | `ccr_agent_proxy_credential_updated` | Kept |
| A person entering a secret in claude.ai | `ccr_agent_proxy_credential_rotated` | New |
| Sign-in or automatic renewal of an `oauth2_authorization_code` credential | `ccr_agent_proxy_credential_rotated`, with no Bundle ID | Kept |

A Bundle is the configuration that holds the credential. For a rotated event, compare `previous_credential_id` with `credential_id` and re-key the row when they differ. An `mcp_oauth` sign-in is separate: it's recorded as one credential created and another deleted. The Claude Tag API is in beta, for Claude Enterprise organizations only.